**We have an approved-models list for Claude Code on Bedrock. How do I make sure the startup checks, and whatever they fall back to, stay inside that list?**

Set `enforceAvailableModels` in managed settings. It limits the startup model checks, and the fallback they choose, to the models that your `availableModels` list permits.

The startup model checks are the step where Claude Code confirms that your Amazon Bedrock account can use the models it plans to run. If nothing is pinned and the default model isn't available, Claude Code falls back to an earlier model version for the session, or to a Sonnet model when no Opus version is available. Enforcement keeps that fallback within your list.

Two conditions apply: this works on the Amazon Bedrock Invoke API, and it needs Claude Code v2.1.287 or later.